A 400 error on a Claude Files API download is what you get when you ask for a file that you uploaded. Downloading is reserved for generated output, meaning files that skills or the code execution tool created, such as a chart. To tell the two kinds apart before making the request, retrieve the file's metadata and look for `"downloadable": true`, which marks a file whose content can be fetched.